**Q: Does archiving an MCP tunnel on Claude Platform need a special permission of its own, separate from creating one?**

It needs the same role as creating one: admin in your organization. That role covers the changes you make to MCP tunnels in the Claude Console, namely creating and archiving tunnels, rotating the tunnel token, and managing certificates.

The developer role is view-only here. Someone who holds it can open the **MCP tunnels** page and look at a tunnel's details but can't change anything, so a developer who wants a tunnel retired has to ask an admin. That admin should know that archiving is permanent and stops connections immediately. MCP tunnels route traffic to MCP servers in your private network and are in research preview.